A language tutor holds French conversation practice over Zoom through a custom Windows app. She wants her students to see on-screen text without it being turned into another language, but the app was built from sample code that translates into Chinese. She asks the app's developer how to switch that off.

According to the Windows Meeting SDK captions guide in the Zoom plugin (anthropics/knowledge-work-plugins), language ID -1 disables translation. Passing it to `SetTranslationLanguage()` on the `IClosedCaptionController` means the app receives closed captions without translation. The guide's live transcription sample passes 1, the ID for Simplified Chinese, so the developer changes that argument, with `g_captionController` holding the controller:

```cpp
err = g_captionController->SetTranslationLanguage(-1);
if (err != SDKERR_SUCCESS) {
    std::cerr << "Failed to set translation language: " << err << std::endl;
}
```